**What kind of company is Scribd, Inc., the one Anthropic wrote a customer story about?**

Scribd, Inc. is a multinational technology company focused on the written and spoken word. Two of its products, Scribd and Slideshare, carry a massive collection of user-generated content, meaning material that users upload themselves. Together those two platforms hold hundreds of millions of documents and more. Anthropic's case study on the company files it under the entertainment industry, gives its size as medium, and places it in North America. The Anthropic product listed for Scribd, Inc. is the Claude Platform.